INC-2031, a fictional test-fixture thread in the On-Call Kit (GitHub repository anthropics/oncall-kit), depicts a silent failure in continuous integration (CI). Jordan Lee reports that "a change that must fail unit tests just merged green", asks whether tests are running at all, and sees no alert. Priya Shah investigates and names the root cause as "skip-filter over-match after refactor", meaning that the filter for skipping tests matched too much following a refactor. The fix was to revert the filter, after which the count recovered.